A property management company lets staff use Claude with tools. Its developer screens what employees type but also wants to approve each action before it runs.

Inference hooks for Claude Enterprise cover both through two switches, each on by default. **Check prompts and tool calls** sends each prompt to the organization's AI security server. **Validate tool calls** also sends the tool calls in each of Claude's responses and waits for the server's verdict before they run.

The second depends on the first. While **Check prompts and tool calls** is off, **Validate tool calls** shows as off and can't be changed, so a developer who finds it locked should turn prompt checking on. Neither switch sends anything while the main control, **Enforce verdicts**, is off. Each switch asks for confirmation and then saves on its own.